Boris Cherny of Anthropic was listed to speak first on the Code w/ Claude 2026 Tokyo agenda, once check-in and breakfast ended at 09:30. His slot on the Founder stage was planned to last until 09:45, with both times given in Japan Standard Time (JST). The agenda titled this quarter-hour opening slot the Community general session.